**Q: The Claude API endpoints for a service account's workspaces want an `org:admin` token. Is logging in with `ant` the only way to get one?**

It is one of two ways. The first is the login command with the scope named explicitly:

```
ant auth login --scope org:admin
```

The second is a workload identity federation (WIF) rule, which can also supply an OAuth access token with the `org:admin` scope. A token from either route meets the requirement on all three beta endpoints: Add Workspace To Service Account, List Workspaces For Service Account, and Remove Workspace From Service Account. An Admin API key is not a third option, since these endpoints do not accept one.